Turning telemetry off in Claude Code hides the two commands that attribute spend for Claude Enterprise, `/project` and `/tags`, because they depend on feature-flag fetching. When `/tags` is missing, the fix to try is a restart of Claude Code or, in VS Code, Developer: Reload Window. Tags also don't always persist. Reloading the VS Code window or starting a new conversation means running `/tags` once more. Resuming a terminal conversation on the same computer restores its tags only in Claude Code 2.1.346 or later; older versions need the command repeated.